Owen is retiring an old proxy server that served his company's self-hosted Claude Code runners. He wants to cancel the key it used, but nobody kept a copy of that key.

He needs the key's identifier, and the Compliance API activity feed has it. The `claude_code_runner_pool_proxy_key_minted` activity is recorded when an administrator mints an agent proxy key, which a customer-run agent proxy trades for short-lived proxy tokens:

```
GET /v1/compliance/activities?activity_types[]=claude_code_runner_pool_proxy_key_minted
```

The entry's `jti` field is the minted key's unique identifier, taken from its JWT `jti` claim, and it can be used to revoke that key later. `runner_pool_id` names the runner pool the key was minted for, such as "ccpool_01HX...", which lets Owen narrow the entries to the right pool. The optional `expires_at` date-time says when the key expires. The key itself is never recorded.